To get an `IChatClient` with function invocation that talks to the Claude API, start with an `AnthropicClient` from the Anthropic C# SDK and import the `Microsoft.Extensions.AI` namespace. `IChatClient` is the interface from Microsoft's `Microsoft.Extensions.AI.Abstractions` library.

```csharp
using Anthropic;
using Microsoft.Extensions.AI;

AnthropicClient client = new();

IChatClient chatClient = client.AsIChatClient("claude-opus-5-6")
    .AsBuilder()
    .UseFunctionInvocation()
    .Build();
```

The builder step `UseFunctionInvocation()` adds function invocation. The conversion itself, along with the choice of the `claude-opus-5-6` model, happens in `AsIChatClient`.